The test for promptable and non-promptable offerings supplies the answer when the Claude Console asks about your end users during creation of an Enterprise Frontier Safeguards (EFS) workspace on Claude Platform. The question doesn't always appear. If it does and the test leads to **No**, there are two ways forward: pick a user profile for your whole application, or let setup create one, which sends your answer to Anthropic.